**Record types in the Claude for Manufacturing ERP scope: only present or absent?**

There is another status in the plugin's sample. The Record types line of the sample `### ERP scope` section gives each ERP record type a status, and alongside "present" and "absent" it shows "present, none for this plant". That wording marks a record type that exists in the ERP account but holds nothing for the plant being set up. Here is the sample line:

```markdown
- **Record types:** item, assemblyitem, salesorder, purchaseorder, itemreceipt,
  inventorynumber, vendor, location - present. itemfulfillment - present, none
  for this plant. workorder - absent
```

In this example `itemfulfillment` exists in the account with no records for the plant, while `workorder` is absent altogether.